Focusing an automated pull request review on security, performance or accessibility is done by editing the command configuration. The same configuration is where a user adjusts the confidence threshold, the cutoff (80 by default) that decides which scored findings become comments. Both options are features of the Code Review plugin, which is run with `/code-review` and listed in the claude.com marketplace.